**When a server may return `CreateTaskResult` (MCP Tasks extension)**

`CreateTaskResult`, the task handle for an asynchronously processed request, MUST NOT be returned until the task is durably created. SEP-2663, the Model Context Protocol (MCP) Tasks Extension proposal created 2026-04-27, defines that point as the moment a `tasks/get` for the returned `taskId` would resolve. A server in an eventually-consistent environment MUST wait for consistency before it responds. As a result, clients do not have to poll speculatively for task creation. The SEP is Final and historical, with the current specification as the authority.